**Could I use my key's audit log as a counter for Claude API traffic?**

*I assumed each API request triggers one call to my key, so the totals should line up.*

They won't. After a customer-managed key, one that you create in your own key management service, takes effect on an Enterprise Frontier Safeguards (EFS) workspace, its audit log does show calls from Anthropic, but not one for each request. Use the log to check who reaches the key rather than to count requests: every call from outside your team should come from the identity named on the setup page for your key's service. On a workspace that already serves traffic, the key can take up to a day to take effect after you save. EFS on Claude Platform is in beta.